A note that a chart's numbers were rechecked belongs in the message text, provided the skill's format has room, and it must never appear on the chart image. The check in question re-derives headline numbers and other claims from raw rows before upload. `references/charts.md` in claude-tag-oncall, the oncall plugin for @Claude Tag, sets this placement rule for the step it names adversarial re-derivation.